An IT helpdesk bot runs long troubleshooting chats with compaction turned on. Compaction is the Claude API's beta context management feature, requested with `Betas = ["compact-2026-01-12"]` and a `BetaCompact20260112Edit`. The C# developer's health check counts every such block in a reply as a success, and he wonders whether that is enough.

The presence of the block doesn't prove success. In the Anthropic C# SDK, `BetaCompactionBlock.Content` is null if compaction failed, so the test is `compaction.Content is not null`:

```csharp
foreach (BetaContentBlock block in resp.Content)
{
    if (block.TryPickCompaction(out BetaCompactionBlock? compaction))
    {
        Console.WriteLine($"compacted: {compaction.Content is not null}");
    }
}
```

Here `resp` is the `BetaMessage` from `client.Beta.Messages.Create`. The code prints only true or false, since the content itself can hold secrets and shouldn't be shown or logged.